Aiko chairs a Model Context Protocol (MCP) Working Group in her spare hours. She writes every agenda, moderates every call and types the notes while people talk, and she wonders whether the chair is allowed to hand any of this off.

SEP-2149, the MCP Group Governance and Charter Template (Final, created 2025-01-15), encourages exactly that. Leads, who provide a group's operational leadership, should actively bring WG Members (sustained contributors with demonstrated expertise) and Participants (active contributors to discussions) into operational duties. The duties named are preparing agendas, taking meeting notes and facilitating discussions. Aiko might ask one Participant to draft the next agenda, a WG Member to take notes, and another to run part of the discussion. SEP-2149 is preserved as the design stood at acceptance, so later process changes do not appear in it.